The Chrome DevTools plugin in the Claude marketplace automates browser interactions in a live Chrome browser. Its listing names six kinds of action that have tools: clicking, typing, filling forms, uploading files, navigating pages and handling dialogs. A user triggers such actions by asking Claude, as in the listing's example prompt "Open my app at localhost:3000 and click the login button".